**Q: I set up the law-student plugin a while ago. Is there a way to tweak a single setting without sitting through the whole interview again?**

Yes, that is the job of `/law-student:customize`, the `customize` skill of the law-student plugin in Anthropic's claude-for-legal GitHub repository. It is a guided way to change one thing in your study profile. You don't re-run the cold-start interview, which is the plugin's first-run intake about your classes, bar and materials, and you don't hand-edit YAML. The command accepts an optional argument, hinted as `[section name, or describe what you want to change]`, so you can name a part of the profile or put the change in your own words.

```
/law-student:customize
```